Sync logic that tracks removals cannot use one rule for both chats and cloud sessions. Scanning a list works for chats that users delete in claude.ai, because Anthropic's Compliance API still lists them, without their content, and sets a field to mark the deletion. Scanning finds no entry for a deleted remote session (a session in the cloud), since it is not listed and a request to its messages endpoint gets a 404. The chat marker to check is `deleted_at`.